When a flag, environment variables and a settings key all name a model for a Claude Code session, the order from strongest to weakest is `--model`, then `ANTHROPIC_MODEL`, then the `model` setting, then `ANTHROPIC_DEFAULT_MODEL`. The last is a fallback for when no other mechanism has selected a model. The first two act for a single session and can override a managed `model` value, but they don't escape an `availableModels` list, the allowlist that limits which models you can name.